**Q: A colleague told me the only management tool in the Supermetrics plugin for Claude is the one for campaigns. Is that so?**

Your colleague is mistaken. Supermetrics Marketing Analytics, a plugin in the Claude marketplace, lists six tools whose names begin with `manage_`:

- `manage_campaign`
- `manage_social_media`
- `manage_dashboards`
- `manage_business_context`
- `manage_audits_and_monitors`
- `manage_user_and_team`

The campaign tool is one of them, and the other five are named for social media, dashboards, business context, audits and monitors, and user and team. The plugin's listing describes its purpose as analyzing and managing both ad campaigns and social media.